**Re-enable** is the action on the Claude Console's API keys page (`platform.claude.com/keys/api-keys`) that turns a disabled key back on. It reverses **Disable**, one of the page's two ways to stop a key. The other way, **Delete**, is permanent. Re-enabling has one restriction: it isn't possible while **Allow creating new API keys**, a setting that an organization admin controls for the whole organization, is turned off.